# Two engineers debug a Claude API Go SDK v2 build

*Priya had upgraded a service to Go SDK v2, which uses API version `2026-10-21`, and asked Tomás to look at the failures.*

**Priya:** I replaced every `OfContainers` with `OfContainer`, and now one file breaks.

**Tomás:** Which union does that file use?

**Priya:** `MessageCreateParamsContainerUnion`.

**Tomás:** That one keeps `OfContainers`. The latest Go SDK changes the spelling in the beta unions only, so revert that file.

**Priya:** A colleague copied my `OfBetaManagedAgentsAgent` line and gets `unknown field`. It compiles for me.

**Tomás:** He is probably on an older v2 release. Those keep a stray `s` that the latest version drops from six beta union field names. He needs `OfBetaManagedAgentsAgents`, or an upgrade. For `undefined` or `unknown field` on these names, try the other spelling.

**Priya:** What are the others?

**Tomás:** Besides those two, `OfBetaManagedAgentsAdvisors` is now `OfBetaManagedAgentsAdvisor`, `OfBetaManagedAgentsMultiagentSelfs` is `OfBetaManagedAgentsMultiagentSelf`, and `OfBetaManagedAgentsAgentWithOverridess` is `OfBetaManagedAgentsAgentWithOverrides`. In the long one the `s` sits in the middle: `OfBetaManagedAgentsModelConfigsEffortBetaManagedAgentsEffortLevel` becomes `OfBetaManagedAgentsModelConfigEffortBetaManagedAgentsEffortLevel`. The constructors named after the agent and advisor fields lose the `s` too. The other four have no constructor in v2.

**Priya:** Last one. Is this another spelling problem?

```go
case string(anthropic.BetaManagedAgentsAgentMessageEventTypeAgentMessage):
```

**Tomás:** No, changing letters won't help. A required field with only one possible value used to get its own enum, and v2 removed those enums. For a response, you compare with the string:

```go
switch event.Type {
case "agent.message":
}
```

**Priya:** Does the event JSON change?

**Tomás:** It doesn't. The SDK sends and reads the same JSON as before.